**Briefing: how the commercial-legal plugin reports its integrations**

The commercial-legal plugin (Commercial Counsel Plugin) in Anthropic's anthropics/claude-for-legal repository keeps a list of connected tools in its team practice profile, the file `~/.claude/plugins/config/claude-for-legal/commercial-legal/CLAUDE.md`. The list sits under the heading `## Available integrations`, and the cold-start-interview skill maintains it.

**Refreshing the list.** Connections change after setup, when a user connects or disconnects an MCP (Model Context Protocol) connector. To make the plugin notice without going through full setup again, run:

```
/commercial-legal:cold-start-interview --check-integrations
```

This repeats the availability check for four kinds of integration: CLM (contract lifecycle management), e-signature, document storage and Slack. It updates `## Available integrations` and does not re-interview the user.

**What the marks mean.** The skill sets a strict standard for reporting a probe's result. A ✓ is to appear only when an MCP tool call actually succeeded. A connector that is configured but untested gets ⚪, together with a one-line how-to for confirming it. A declaration in `.mcp.json` is never enough by itself for a ✓; the skill's reason is that this "misleads users into thinking something is wired up when it isn't."

**How a CLM connection shapes the end of setup.** When the interview finishes, the skill tells Claude to summarize what it heard, ask what it got wrong and offer a test review of a contract. A further offer, to bulk-load the renewal register, is made only if a CLM is connected.